To learn which outsider took up an invitation to an artifact, read `invitee_user_id` on the acceptance record in the Claude Compliance API. That record appears in the artifact owner's organization once the invited person has signed in using a verified account and accepted, at which point the artifact is open to them. In the `GET /v1/compliance/activities` feed its type is `claude_artifact_invite_accepted`.